**I don't have a link to the site I like, only a screenshot saved on my laptop. Is WeInc's Copy Any Design useless to me, then?**

No, a screenshot is enough. WeInc's Copy Any Design plugin for Claude accepts three kinds of starting material: a link to any public page, a screenshot, or a mock-up. From whichever one you share, WeInc rebuilds the design for your business. There is also a further route for work you have already done: a design made in Claude Design can be brought in from its shared link. If you do go the link route for an ordinary website, the page needs to be a public one.